**Ending charges from scripts left open by a refusal**

Stopping the agent does not always stop the meter in Claude Managed Agents with async tools. After a refusal or an error, open scripts keep adding runtime as they work, and may add it even when paused by the server over a large amount of unread output. More generally, any time in `running` counts, even pure waiting on a script or server-run call, whereas an idle session with only a call awaiting you counts nothing. To end the leftover scripts, send `user.interrupt`.